Three tools on one Claude marketplace listing concern Wix sites themselves rather than documentation. Going by their names, ListWixSites is for listing sites, ManageWixSite is for managing a site, and CallWixSiteAPI is for calling a site API. This trio belongs to the Wix connector for Claude, which has 12 tools in total.